A construction-estimating product uses Claude with two add-on packages: Anthropic's spreadsheet one and the company's own pricing bundle. The developer wants each release of the product tied to fixed revisions of both, and has written a helper that expects every revision to be a date.

Both packages are Agent Skills, folders of instructions, scripts, and resources named in the Messages API `container` parameter. The optional `version` field pins a Skill, but its format depends on the source. Anthropic Skills use date-based versions such as `20251013`. Custom Skills use version IDs such as `skver_01AbCdEfGhIjKlMnOpQrStUv`. Either kind accepts `latest`.

Entries in the `skills` list therefore follow these formats, shown in Python with example values:

```python
{"type": "anthropic", "skill_id": "xlsx", "version": "20251013"}
{"type": "custom", "skill_id": "skill_01AbCdEfGhIjKlMnOpQrStUv", "version": "skver_01AbCdEfGhIjKlMnOpQrStUv"}
```

The helper has to allow both forms. The request also needs the code execution tool in `tools`.